A customer support manager notices that every agent on his floor has asked Claude to save a personal version of the refund-reply routine, and the answers have started to drift apart. He wants no new ones, but the routines already in use must survive. These saved routines are skills, and in Claude Desktop on third-party (3P) the administrator controls them with the managed configuration key `skillCreationEnabled`, which defaults to `true`.

Once the administrator sets `skillCreationEnabled` to `false`, users can't create or upload skills in the app. Claude also stops offering to create a skill or update one. Existing skills keep working, so the agents' current refund routines stay usable, and the key does nothing to switch off the versions that they saved earlier.